**I read that Cox got a 7x return on AI in year one. Is that accurate, and how did they measure it?**

That matches what Cox Communications reported. In Anthropic's case study dated June 29, 2026, Cox saw a 7x return on its first year of AI investment, work that included rebuilding its B2B marketing and sales with Claude and Accenture.

The number was tracked deliberately. The team of Mark Greatrex, Cox's president, built business cases and then read back the ROI (return on investment) against them. The case study says this result, along with the operational gains beneath it, kept Cox investing in AI even while other discretionary work was being trimmed.